Not every organization or environment gets full use of the beta IP allowlist endpoints in the Claude Admin API. Where a cloud platform manages the organization, they are unavailable and answer 403 or 404. An organization that has left Claude Enterprise, or another unsupported type, sees 400 `organization_type_not_supported`. Calls from a Claude sandbox with restricted network access must be made from outside it, or they return 403 `sandbox_egress_restricted`. Where Anthropic sets the list, reads work and replacing doesn't, so contact support about 403 `ip_allowlist_changes_disabled`.